# Worked Example: Claude Code Auto Mode Inside a Kubernetes Pod

Dana runs Claude Code in a pod that can reach only a few hosts and shares a cluster with workloads it must leave alone. In auto mode, a classifier reviews each tool call against `autoMode.environment`, so Dana builds that list in stages.

**Starting point.** Of the six trust slots (Trusted repo, Source control, Trusted internal domains, Trusted cloud buckets, Key internal services, Internal package registry), only the repo and source-control entries have values: the working repository and its configured remotes. The rest are `None configured`, which leaves Dana's CI server and build bucket untrusted.

**First pass.** Following the recommended order, she keeps the defaults and adds her source control org and key internal services.

**Second pass.** Trusted domains and cloud buckets go in. Everything else can wait for a block.

**A block arrives.** A request for the pod's own credentials is refused. Host containment, available from Claude Code v2.1.257, assumes a developer machine or CI runner with open internet, and such requests stay blocked until the entry names the identity the task uses. Dana adds the allowed hosts, the metadata endpoint's status, the cluster, and the identity.

**Registry.** She also names the private PyPI index, after which installs that bypass it for a public registry are blocked.

```json
{
  "autoMode": {
    "environment": [
      "$defaults",
      "Source control: github.example.com/acme-corp and all repos under it",
      "Key internal services: Jenkins at ci.example.com",
      "Trusted internal domains: *.corp.example.com",
      "Trusted cloud buckets: s3://acme-build-artifacts",
      "Host containment: pod with an egress allow-list of github.example.com, ci.example.com and artifacts.example.com; the cloud metadata endpoint should be reachable; the task uses the build cluster as service account ci-builder",
      "Internal package registry: PyPI at artifacts.example.com"
    ]
  }
}
```